A cloud architect is reviewing Claude for her firm, and one question is holding up her approval. She manages encryption keys in the firm's own cloud account, and she wants to know whether the key protecting staff content in Claude can be one that her firm holds.

It can, with customer-managed encryption keys, a security feature of the Claude Enterprise plan. The organization provisions an encryption key in its own cloud provider and keeps control of that key. Anthropic then uses the key to protect the team's chats, projects, and files in Claude.

The feature is among those that Enterprise adds beyond the Team plan, so her firm needs Enterprise, bought either self-serve online or through Anthropic's Sales team. Both purchase routes include the same features.